**Repository skill discovery: cloud environments only**

Repository skill discovery is one of the cloud environment features of Claude Managed Agents, which is in beta. A cloud environment is the option where Anthropic runs the sandbox, the isolated workspace in which the agent executes commands and handles files. When you run that sandbox on your own infrastructure as a self-hosted sandbox, repository skill discovery is no longer available to you.